Medium risk is the highest rating that the partner-built Zoom plugin's security guide gives to any way a Zoom App accesses data. It goes to the server-side REST API, which uses OAuth access tokens to reach the full Zoom API for users, meetings and recordings. Two layers are rated low. Meeting context, user info and UI controls come through the contextual SDK, authorized by `config()` capabilities and scoped to the current context. Read-only user identity and meeting info, obtained by decrypting with the client secret, come from `X-Zoom-App-Context`.